# Forum answer: "Which issuer and audience do I give Anthropic for my AKS pod?"

**Question.** My pod on Azure Kubernetes Service (AKS) calls the Claude API with Workload Identity Federation (WIF). I have a cluster issuer URL, a tenant issuer URL, `api://AzureADTokenExchange` and an app registration. Which ones go into the Claude Console?

**Answer.** It depends on which token Anthropic receives.

On the route through Microsoft Entra, the pod takes the projected service account token from the path in `AZURE_FEDERATED_TOKEN_FILE` and redeems it at `https://login.microsoftonline.com/<TENANT_ID>/oauth2/v2.0/token` using a federated `client_credentials` grant. Entra returns its own access token, and that token is what you give the Anthropic SDK as the identity token. The Anthropic settings therefore describe the Entra token:

- **Federation issuer:** `issuer_url` must equal the token's `iss` claim with no difference at all. For v2.0 tokens the value is `https://login.microsoftonline.com/<TENANT_ID>/v2.0`.
- **Federation rule:** `audience` must equal the token's `aud` exactly. For v2.0 tokens that is the client ID of the app registration you created to represent the Claude API audience.

A mismatch in either setting makes the exchange fail.

`api://AzureADTokenExchange` belongs on the managed identity's federated credential in Azure. It is the fixed audience that Entra expects on Kubernetes service account tokens coming in, and it has no connection to the Claude API audience. A rule with that string as its `audience` would not match the Entra token's `aud`.

The cluster's OpenID Connect (OIDC) issuer URL goes to Anthropic on the other route, WIF with Kubernetes. There the pod skips the Entra exchange and presents the projected token directly, and the cluster's issuer is registered with Anthropic in place of the Entra tenant.